**Five Zoom Rivet Scenarios Compared**

The `rivet-sdk` skill in the partner-built Zoom plugin for Claude names five high-level scenarios for Zoom Rivet. The skill describes Rivet as a server-side Node.js framework for JavaScript and TypeScript that packages OAuth and token handling, webhook event consumption, typed REST API endpoint wrappers and multi-module server composition.

| Scenario | What defines it |
|---|---|
| Team Chat slash-command bot | The bot is enriched with the Team Chat data API. |
| Multi-module backend | Users, Meetings, Team Chat and Phone share one process. |
| Video SDK telemetry backend | It uses the `videosdk` module's event stream and API surfaces. |
| ISV orchestration layer | It has tenant-aware token storage and per-module webhooks. |
| AWS Lambda webhook processor | It is built with Rivet's `AwsLambdaReceiver`. |

The scenarios differ in how they are described. The slash-command bot and the telemetry backend each center on one Zoom product, Team Chat in the first case and the Video SDK in the second. The multi-module backend is defined by breadth, running four modules inside a single process. The ISV (independent software vendor) layer is the one that mentions tenants, pairing token storage that is aware of them with webhooks set up for each module. The Lambda processor is the only scenario that names a hosting platform, and `AwsLambdaReceiver` is the Rivet component that it names for processing Zoom webhooks on AWS Lambda.